House style notes for a newsroom's copy-editing agent live in its memory directory. The developer is moving tool execution to the paper's own servers and is about to search the instructions for paths that need rewriting.

No rewrite is needed, because Claude Managed Agents (beta) places memory stores at `/mnt/memory/` in both kinds of environment. What differs is how they arrive. In a cloud environment, where Anthropic runs the sandbox, Anthropic mounts them at that path. In a self-hosted sandbox, they are downloaded to `/mnt/memory/` and synced by the worker, the program you run to carry out tool calls. Memory stores still reach Anthropic in that setup. One platform limit applies: on Claude Platform on AWS and Claude Models on Google Cloud (Anthropic managed), only sessions in a cloud environment can use memory stores.